`claude_code_self_hosted_orchestrator_poll_errors_total{error_kind}` is the cumulative count of failed PollSpawnHints calls from the Claude Code self-hosted orchestrator, the process that starts runners as sessions queue. Its `error_kind` label is `transport`, `timeout`, `5xx`, `429`, or `4xx`, and all five series exist from process start. Alert on `rate(...[5m]) > 0`. A related counter, `claude_code_self_hosted_orchestrator_nack_errors_total{error_kind}`, needs Claude Code v2.1.348 or later and counts spawn failures that the orchestrator couldn't report to Anthropic, using the same five kinds. Self-hosted environments are in public beta on Team and Enterprise plans.